**Confirming that Gusto saved a time entry**

Blank clock times beside a contractor's hours mean a Gusto time write succeeded, and repeating the write would be a mistake. Anthropic's small-business plugin points this out because Gusto's native tracking does not return the resulting hours, leaving a fresh call to `list_time_records` as the way to check. Its notes also explain the `ambiguous_job` refusal, which appears when adding time for someone with several jobs before one has been picked. Native updates need `job_uuid` as well, though that parameter is left out for contractors. All of this concerns the tool `record_time`.